**Q: I assumed agents built with the TypeScript Agent SDK get Claude Code's full system prompt automatically. Don't they?**

They don't. When `systemPrompt` is left `undefined`, the session runs with a minimal prompt. To use Claude Code's system prompt, ask for it with the preset object `{ type: 'preset', preset: 'claude_code' }`. The preset form also accepts `append`, a string of additional instructions that extends that prompt:

```typescript
import { query } from "@anthropic-ai/claude-agent-sdk";

const result = query({
  prompt: "Analyze this code",
  options: {
    systemPrompt: {
      type: "preset",
      preset: "claude_code",
      append: "Explain each change in one sentence.",
    },
  },
});
```

If you'd prefer a prompt entirely your own, pass a plain string as `systemPrompt` instead.